**How Claude participates: untagged top-level messages**

**How Claude participates** is the Claude Tag channel setting that controls when Claude replies to a channel's messages. With the setting at its default, a top-level channel message that has no @-mention gets a reply only sometimes, when Claude judges one is warranted. Top-level messages in a group DM that includes Claude are likewise answered only sometimes without a mention. In a channel, including `@Claude` guarantees the reply.